# The manual support model for Claude Desktop on 3P

The manual support model is what an organization opts into when it disables essential telemetry (crash reports, error stack traces, and performance timings) in Claude Desktop on third-party (3P). Under this model, Anthropic gets no crash or error reports from the fleet. To get help with an issue, the organization's team has to gather application logs from the affected machines and send them directly to Anthropic. Anthropic advises keeping essential telemetry enabled during the initial rollout.